Check is a US payroll infrastructure platform with a listing in the Claude marketplace on claude.com. The listing summarizes what it offers in one line: "Run payroll, manage workers, and file taxes via Check". It carries an "Add to Claude" link, and the server it describes connects Claude to the Check Payroll API, so those three jobs can be done through Check from Claude.